**Who changes the number of search matches?**

A catalog lookup on the Claude API does not always have to stop at the default of five results. When a different number of matches is wanted, the adjustment comes from the model as it composes the search. Claude 4.5 and later models do so by setting `limit` in the search input that they pass to the tool search tool, the feature that discovers tool definitions on demand. With no `limit` given, up to 5 matching tools are returned.